`signature_without_evaluating_annotations`, from `_utils`, is the function that contributors to anthropics/anthropic-sdk-python use in place of `inspect.signature` when they have to read a callable's signature. The repository's CLAUDE.md treats this as the second choice: typing the input and branching on the type is preferred. Reading a signature is sometimes needed for backwards compatibility, such as for a callback written before a parameter existed. `accepts_force_refresh` in `lib/credentials/_cache.py` does this.